Mei is new at a nonprofit and nervous about making a visible mistake in Slack. She wants to move a grant-deadline thread from her team's public channel over to the finance channel, and she fears a botched attempt will leave a half-finished post in front of two teams.

The `!fork` command in Claude Tag (Claude in Slack) fails quietly. Suppose she sends this inside the thread that Claude is part of:

```text
@Claude !fork #finance build a timeline for the grant report
```

When the fork can't be set up, Claude answers with a note that only Mei can see, and it posts nothing in either channel. She can then check the requirements: the original thread and the destination must both be in public channels, she and Claude must be members of the destination, and the channel should be picked from Slack's `#` autocomplete.